"Why is there no Python in here?" asks a developer at a crop-forecasting company, whose agent keeps failing to install a plotting library halfway through a rainfall analysis. The agent runs on Claude Managed Agents (beta), with each session in its own Kubernetes pod started by Anthropic's `cma-sandboxes` Helm chart.

Both the missing interpreter and the failed install follow from how that sandbox is built. Anthropic's published sandbox image is Alpine Linux, and it ships with `bash`, `curl`, `jq`, and the `ant` CLI. The chart then runs the image as a non-root user on a read-only root filesystem, which leaves an agent unable to install packages while a session is under way. Rewording the prompt won't change that. Extra tools such as Python or Git have to be added to images that the team builds itself, and the chart's `image.registry` setting is then pointed at the registry that holds them.